**Worked example: reading a `meeting.rtms_started` payload and finding its region**

Zoom sends `meeting.rtms_started` to an app's webhook when an RTMS stream is ready for a meeting. The Zoom plugin in Anthropic's knowledge-work-plugins repository shows this shape:

```json
{
  "event": "meeting.rtms_started",
  "payload": {
    "account_id": "account_id",
    "object": {
      "meeting_id": "meeting_id",
      "meeting_uuid": "meeting_uuid",
      "host_id": "host_user_id",
      "rtms_stream_id": "stream_id",
      "server_urls": "wss://rtms-sjc1.zoom.us/...",
      "signature": "auth_signature"
    }
  }
}
```

Four fields have defined roles. `rtms_stream_id` uniquely identifies the stream. `server_urls` gives the WebSocket signaling server URL. `meeting_uuid` uniquely identifies the meeting and is needed for the signature. `signature` is an auth signature that arrives already computed, an alternative to generating your own.

The hostname in `server_urls` embeds an airport or region code. Here `rtms-sjc1.zoom.us` contains `sjc`, meaning San Jose, California. The other listed codes are `iad` (Washington DC), `sin` (Singapore), `fra` (Frankfurt, Germany) and `syd` (Sydney, Australia).

The plugin's reference extracts the code in two lines:

```javascript
const hostname = new URL(serverUrl).hostname;
const region = hostname.split('-')[1].replace(/[0-9]/g, '');
```

The first line yields `rtms-sjc1.zoom.us`. The second takes the text after the hyphen and strips its digits. The reference's comment gives `sjc` as the result, though evaluated literally the expression keeps the domain suffix and returns `sjc.zoom.us`.

For production, the reference advises routing webhooks to workers in the same region as the Zoom server, which for this payload means workers in the San Jose region.